**Decision guide: does a task fall within the scope of Stats Compass?**

Stats Compass, a plugin in the Claude marketplace, is presented in its listing as a set of multiple data science tools. The listing gives four areas that those tools cover, and a task can be checked against them one at a time.

1. Does the job start with getting a dataset in to work on? Data loading is the first area that the Stats Compass listing names.
2. Does the data need to be tidied before it can be analyzed? Cleaning is the second area on the list.
3. Is the goal to show the data in graphical form? That is visualization, the third area.
4. Does the project involve machine learning? The listing ends with "ML workflows", where ML is short for machine learning.

A yes to any of these questions means the task matches one of the categories that the plugin's description claims. A project that loads a dataset, cleans it, displays it and then moves on to machine learning touches all four.

To add the plugin, open its marketplace page at https://claude.com/marketplace/plugins/stats-compass and use the "Add to Claude" link. That link opens in a new tab.